**Can a skill run a command up front, so Claude gets fresh context instead of only fixed text? Does that work in the Agent SDK too?**

Yes. Skills can inject dynamic context through lines written in the form `` !`command` ``: an exclamation mark followed by the command in backticks, placed in the skill's content. These lines run before Claude sees that content.

The feature is described under injecting dynamic context in the Claude Code skills guide, and that guide's authoring advice applies equally to Claude Agent SDK sessions. In the SDK, the skill remains a `SKILL.md` file on disk, for example `.claude/skills/<name>/SKILL.md`, discovered through the `user` and `project` setting sources.